**We can't remove one history edit. Can I just leave it out of the write-up?** *A tool's definition changes under the same name mid-session, and we don't use the `inline-tools-2026-09-15` beta. Model is Claude Fable 5.2.*

Keep it in. Without that beta, the edit has no natural append-only form (one that only adds to the conversation), so a preserved-thinking migration report lists it under "measured and decided". Record what you measured, what keeping the edit costs, and the setting chosen: `"error"` fails the request on a mismatch, while `"drop_block"` drops the reasoning after the edit and keeps serving.

Set the value explicitly, since defaults differ by model and surface, and log `input_transformations` or the 400s. Never use `"error"` in production while a measured but unfixed cause remains.